**One prompt or many: deciding whether a Claude Agent SDK app needs session handling**

Count the prompts that need to share context. If an app built on the Claude Agent SDK sends one prompt and never follows up, a single call to `query()` does the whole job and no session options are needed. If the app sends multiple prompts and the later ones should know what the earlier ones did, then it has to manage sessions, the Agent SDK's term for the conversation history accumulated while the agent works.